**Q: I've got a pile of CSV exports and would love something that just tells me what's going on in them. Does launch-your-agent have a starting pattern for that, and where could it go afterwards?**

It does. The examples bank of Anthropic's launch-your-agent skill lists a "Data analyst" archetype for Claude Managed Agents, drawn from the `data_analyst_agent` cookbook. Its v0, the first version you build today, takes a CSV or export and produces a narrative HTML report with charts covering what's interesting and what changed.

Three next directions are listed. You can put it on a weekly scheduled deployment that runs against a fresh export. It can live in Slack via the `slack_data_bot` pattern, where the analyst is wrapped in a Slack bot that people @mention with a CSV. Your own app can also embed the report.